`block.type == "text"` is the filter that selects text blocks from `message.content`, the reply returned by `client.messages.create()` in the `anthropic` Python SDK 1.x. Joining the `.text` of those blocks yields the string that Text Completions code in 0.x read from `completion.completion`:

```python
"".join(block.text for block in message.content if block.type == "text")
```

Streaming code follows another route. A completion requested with `stream=True` is ported to `client.messages.stream(...)`, and the text is read from its `text_stream`.